A principal investigator is asking a new hire to spend several weeks planning before touching the bench, and he wants to know what will exist on paper afterward. Skill 9, the Meta-Framework of the scientific-problem-selection skill in Anthropic's bio-research plugin, ends with a final deliverable package. Its eight core documents sit in an organized folder, one for each of Skills 1-8:

```
01_Problem_Ideation.pdf     2 pages
02_Risk_Assessment.pdf      2 pages
03_Impact_Assessment.pdf    2 pages
04_Parameter_Strategy.pdf   2 pages
05_Decision_Tree.pdf        1-2 pages
06_Adversity_Playbook.pdf   2-3 pages
07_Problem_Inversion.pdf    1-2 pages
08_Integrated_Plan.pdf      4-6 pages
```

The number in each file name matches the skill that produces it. The Integrated Plan from Skill 8 is the longest, and it is written after a review of the outputs of Skills 1-7. The whole package totals about 20-25 pages of documentation plus supporting materials.